**Claude Duet's suggestion to connect Link**

Claude Duet suggests connecting Link when a user asks for something that needs a payment. Link is Stripe's digital wallet, and connecting it lets Claude Duet pay for purchases that the user approves. The connection can also be started at any point from the avatar in Claude Duet, through the option to connect payments. Claude Duet is a research preview for Pro and Max plans in the US, and Link needs a US payment method.